Three separate clips, one 9:16 video, and a transition at each cut make up a sample task on a Claude marketplace listing. The user states the request in plain language, asking for the clips to be joined. This example stands for editing and assembling videos, which is one of the listed uses of the Picsart Media Studio plugin.